Option as Meta is a terminal setting that macOS users must configure before certain Claude Code shortcuts work. The Option/Alt shortcuts that require it are `Alt+B`, `Alt+F`, `Alt+D`, `Alt+Y`, and `Alt+P`. `Option+T`, which toggles extended thinking, is an exception and works on macOS without the setting. More generally, Claude Code's keyboard shortcuts may vary by platform and terminal.